**ruff, pyright and pytest in the Computer-Use Demo**

`ruff`, `pyright` and `pytest` are the testing and code quality tools that the CLAUDE.md of anthropics/claude-quickstarts lists for the Computer-Use Demo. `ruff` does both linting and formatting, `pyright` checks types, and `pytest` runs the tests, either all of them or a single named one.

```bash
ruff check .      # lint
ruff format .     # format
pyright           # typecheck
pytest            # run tests
pytest tests/path_to_test.py::test_name -v   # run a single test
```